Prior reasoning takes up room. In a Claude API conversation, one assistant turn can hold multiple thinking blocks when interleaved thinking is used, alongside multiple content blocks when tools are involved. A developer can retain more of that earlier thinking so reasoning carries through, or clear it more aggressively to save context space. Making that choice in place of the model's default is the job of `clear_thinking_20251015`, the thinking block clearing strategy in context editing (beta).